Sales reps at Oluwaseun's company photograph long meal receipts in two halves, and his expense script has to pair the business name with the amount paid. He wonders whether one request to Claude can cover both halves. The Claude Cookbook's vision best-practices notebook (May 8, 2024) tried that with the Messages API in Python, with the model set to `claude-opus-5-5`. It sent a receipt split into two PNG images as two `image` content blocks in one `user` message, followed by the text block "Output the name of the restaurant and the total." Claude replied that the restaurant was The Breakfast Club and the total was $78.86. Oluwaseun can therefore send both photos in a single message, placing the two base64-encoded image blocks first and the instruction last, without stitching the halves back together.